**The system prompt of `guided_sublease_summary`**

The `system` parameter in the Claude Cookbook's domain-specific sublease summarizer carries a role written for that document type. The Python function `guided_sublease_summary` passes it to `client.messages.create`, where `client` is the API client and `prompt` holds the summarization instructions along with the agreement text:

```python
response = client.messages.create(
    model=model,
    max_tokens=max_tokens,
    system="You are a legal analyst specializing in real estate law, known for highly accurate and detailed summaries of sublease agreements.",
    messages=[{"role": "user", "content": prompt}],
    stop_sequences=["</summary>"],
)
```

Here `model` defaults to `claude-sonnet-5-5` and `max_tokens` to 8192.